Changing a Claude Enterprise setting, such as one that doesn't match Anthropic's recommendation, happens on the page for that setting in Organization settings. The page that reports the mismatch leaves settings untouched, so opening and reviewing it alters none of them. That view-only page, reached through "Security posture" in Organization settings, is the security center.